The Chrome DevTools plugin, listed in the Claude marketplace as chrome-devtools-mcp, gives a coding agent five ways to examine a page in a live Chrome browser. It inspects network requests, reads console messages with source-mapped stack traces, captures screenshots, takes DOM snapshots and executes JavaScript in the page context. These features serve network analysis and debugging, two of the four areas its tools cover.